Service notices for a city bus network are sent to Claude one notice per block by a rider information app. The developer also has a name for the set, a background remark about when it was collected, and a switch for source references, and has been tempted to tuck all three in beside the notices.

In a custom content `document` block for the Claude API citations feature, those three belong one level up. `title`, `context` and `citations` are siblings of `source`, which holds only the type and the blocks. In Python:

```python
{
    "type": "document",
    "source": {
        "type": "content",
        "content": [{"type": "text", "text": "Route 4 detours via Elm Street."}],
    },
    "title": "Bus service notices",
    "context": "Collected this morning from the depot board.",
    "citations": {"enabled": True},
}
```

Text in `context` is not cited from, so anything riders should see quoted must go in a content block.